After a long afternoon of refactoring with Claude Code, a freelance web developer named Tomás is left with several puzzles. He cannot say which tools the session called, how many times it went to the language model, how many tokens it consumed, or where something failed along the way.

Dash0's plugin for Claude Code records the data behind each of those questions. It captures four kinds of activity from Claude Code sessions: tool calls, LLM invocations (the requests made to the large language model), token usage, and errors. All four are captured as OTel traces, where OTel is short for OpenTelemetry and a trace is a recorded account of the operations that took place. With the Dash0 plugin, made by Dash0 and listed in the claude.com plugin marketplace, installed for future sessions, Tomás can read those traces rather than reconstruct events from memory.